Pausing or enabling a campaign, ad group, ad or asset from Claude is a change that Windsor.ai's plugin makes once it is confirmed. The same applies to setting budgets, bids, max cost per click (CPC), target cost per acquisition (CPA) and return on ad spend (ROAS). Google Ads and Microsoft Ads (Bing Ads) are the platforms covered. In Windsor.ai for Search Ads, these edits belong to the `search-ads-manage` skill.